Sample pairs like `age: 28` or `eye_color: green` show Claude what keys and values should look like when a tool's schema names no fields. The Claude Cookbook recipe on extracting structured JSON with tool use (April 3, 2024) puts them in the user prompt of its Python unknown-keys example, together with the rule that any number of inputs is accepted, the characteristic name serving as key and the characteristic value as value. That guidance is written for the tool `print_all_characteristics`, whose schema is `{"type": "object", "additionalProperties": True}`.